**Q: I've raised `max_buffer_size` before to silence an overflow, but I picked the number at random. Is there a sensible way to size it in the Python Claude Agent SDK?**

Let the workload decide. The Claude Cookbook recommends 10MB for typical multimodal work, meaning agents that handle images alongside text, and something higher for processing large documents. The option lives in `ClaudeAgentOptions` and defaults to 1MB:

```python
from claude_agent_sdk import ClaudeAgentOptions

options = ClaudeAgentOptions(max_buffer_size=10 * 1024 * 1024)
```

After choosing a value, watch for buffer errors and adjust when they appear. Also ask whether the agent needs full images at all, since a description or a smaller thumbnail is sometimes enough.